**`linked_billing_required`**

`linked_billing_required` is the error that the Claude API returns when an organization *limited to billing customers* sends a model request that doesn't bill a user profile, the record that stands for a customer. Anthropic sets this limit on some organizations that pass Claude API access on to their customers. Such an organization must bill every model request to a linked user profile through Linked billing (beta, Claude Platform OAuth). It can't pay for requests itself, and it can't use features unable to bill a customer, such as Message Batches or Claude Managed Agents.